A router sends one turn of a Claude API conversation to a different model, and mismatch entries show up afterward. If they report that the current model cannot read blocks from the model that produced them, nothing is wrong: such entries are expected after a switch, are unbilled, and carry the name `model_binding_mismatch`. If they report a change in the history before a thinking block, the harness has something to fix for preserved thinking. That entry, the only harness finding of the two, is `prefix_binding_mismatch`.